When an application makes only Messages API calls to Claude and its team wants to debug failed or slow requests from traces, four platforms present exactly the same coverage. Every model can be traced, the Messages API is the single API listed, and Managed Agents has no entry. That shared OpenTelemetry support describes Amazon Bedrock, Amazon Bedrock (bedrock-runtime), Claude Models on Google Cloud (Google managed) and Microsoft Foundry. Choosing among those four neither adds nor removes a traceable API.